**`toolsets`, `readOnly` and `toolPolicy` in the local GitHub connector**

`toolsets`, `readOnly` and `toolPolicy` are optional fields in the local GitHub connector entry for Claude Desktop on third-party inference. `toolsets` is a comma-separated list of github-mcp-server toolsets to enable and falls back to the bundled server's defaults. `readOnly` set to `true` starts the server with read tools only, leaving write tools unregistered. `toolPolicy` applies per-tool approval locks, the same way it does for any managed server.

```json
{
  "name": "GitHub",
  "server": "github",
  "clientId": "OAUTH_APP_CLIENT_ID",
  "toolsets": "context,repos,issues,pull_requests",
  "readOnly": true
}
```